A data-cleaning copilot raises Claude's effort for one hard step by inserting a message into the conversation, a feature called per-message effort. Its developer writes his own retries for declined requests, some to Claude Opus 4.8 and some to Claude Sonnet 5, and asks whether that message travels with them.

Both models lack per-message effort, so the handling depends on the model and on whether the retry sends a fallback credit token:

| Retry | Effort message | Token |
| --- | --- | --- |
| Either model, no token | Leave out | None |
| Claude Opus 4.8, with a token | Leave in | Send |
| Claude Sonnet 5 | Leave out | Leave out |

One exception applies to the case where the message stays in. If the retry returns a 400 error for the effort message, he sends it again without the message and without the token.